**Q: I want Claude Code to run my own commands automatically at certain moments. Some of these would be HTTP calls, and I'd like to control which environment variables end up in the headers. Where do I start?**

Start with the `hooks` setting. Hooks are your own commands that run at points in Claude Code's lifecycle, and `hooks` is where you define them.

For the header question, use `httpHookAllowedEnvVars`, which limits which environment variables HTTP hooks can put in headers. A companion key, `allowedHttpHookUrls`, limits which URLs HTTP hooks can target.

All of these can go in any settings file: `~/.claude/settings.json`, `.claude/settings.json`, `.claude/settings.local.json`, or the managed settings your organization deploys.